**Decision guide: three fixes from Claude's web scraper review**

The Claude Cookbook memory tool tutorial (May 22, 2025) shows `claude-sonnet-4-6` reviewing a multi-threaded Python class named `WebScraper`. Claude Sonnet 4.6 diagnosed a race condition, which is unsynchronized modification of shared data by several threads, in two instance lists: `self.results` and `self.failed_urls`. It proposed three fixes, which differ in how they treat that shared data.

| Option | Approach | What happens to the shared data |
|---|---|---|
| 1 | Thread lock (traditional) | The lists stay and a lock guards them |
| 2 | Thread-safe collections | `Queue()` objects replace the lists |
| 3 | Collect results from futures (recommended) | Local lists are filled in the main thread |

**To keep the existing lists, use Option 1.** Add `self.lock = threading.Lock()` in `__init__`, and move the appends to both lists inside a `with self.lock:` block.

**To change the container, use Option 2.** After `from queue import Queue`, both attributes become `Queue()` objects, and `.put()` replaces `.append()`. Because `scrape_urls()` returns a list, the method ends with `list(self.results.queue)`.

**To avoid shared state, use Option 3.** Claude Sonnet 4.6 labeled this the best approach and called it the cleanest. A future is the object that `executor.submit()` returns, and its `.result()` gives the worker's return value.

```python
results = []
failed_urls = []

with ThreadPoolExecutor(max_workers=self.max_workers) as executor:
    futures = [executor.submit(self.fetch_url, url) for url in urls]
    for future in as_completed(futures):
        result = future.result()
        if "error" in result:
            failed_urls.append(result["url"])
        else:
            results.append(result)

self.results = results
self.failed_urls = failed_urls
```

Only the main thread touches the two local lists, and the instance attributes are assigned once, after every thread has completed.